A weather dashboard team has already created an agent and an environment for it. The next goal is to launch a run that uses that environment and carries a readable label.

In Claude Managed Agents (beta), that run is a session, and the Go SDK starts one with `client.Beta.Sessions.New`. Alongside `Agent`, the `anthropic.BetaSessionNewParams` struct takes `EnvironmentID`, the ID of an environment made earlier with `client.Beta.Environments.New` (it looks like `env_...`). The label goes in `Title`.

```go
session, err := client.Beta.Sessions.New(ctx, anthropic.BetaSessionNewParams{
    Agent:         anthropic.BetaSessionNewParamsAgentUnion{OfString: anthropic.String(agent.ID)},
    EnvironmentID: environment.ID,
    Title:         anthropic.String("Quickstart session"),
})
if err != nil {
    panic(err)
}
fmt.Println(session.ID)
```

Note the difference in shape: `environment.ID` is passed directly, while the title is wrapped in `anthropic.String`. The environment has to be created before the session that refers to it.